**Q: Worst case, prompt caching just does nothing and I pay the uncached price, correct?**

The worst case is more expensive than that. A request can write its prompt to the cache without anything being read back, and one badly placed status line is enough to cause this.

Anthropic measured it on August 18, 2026, with a 20-issue triage job on Claude Sonnet 5 and the 5-minute cache. With a 25-token status line at the front of the system prompt, the runs read nothing from the cache and averaged $4.24 USD, more than the same job cost with caching off. A later re-run with the same configuration gave $4.28 USD per run. Placing the line at the end of the newest user turn, after the last cache breakpoint, averaged $0.59 USD.